On race day, a sailing club's assistant works from a notices file that any member can change. The app delivered the morning version by writing a `tool_use` and `tool_result` pair itself. At noon the file changes, and the developer is tempted to overwrite the old result.

On Claude API models with preserved thinking, such as Claude Haiku 5.5, editing an earlier message can invalidate the thinking after it. Both morning messages stay where they are. The noon version arrives as another pair after the next user message, under a new `id`:

```json
[
  { "role": "assistant", "content": [
    { "type": "tool_use", "id": "toolu_app_notices_2", "name": "read_file", "input": { "path": "notices.md" } }
  ] },
  { "role": "user", "content": [
    { "type": "tool_result", "tool_use_id": "toolu_app_notices_2", "content": "Noon version of the file" }
  ] }
]
```

Every further revision gets one more pair and one more fresh `id`.